**Streaming idle watchdogs in Claude Code**

The streaming idle watchdogs are four independent timers in Claude Code that abort a streaming model response when it goes quiet. They exist so that a dead connection fails and doesn't hang. The first-byte deadline waits for response headers. The event-level watchdog watches for parsed response events. The byte-level watchdog watches for bytes on the wire. The body idle timeout also watches for bytes and counts the wait for headers. Each timer has its own default timeout and its own set of connections that it covers.